When Claude needs to run Bash commands or create and edit files in Anthropic's sandboxed container, the Claude API request must use a current version of the code execution tool, meaning `code_execution_20250825` or later. An integration whose sandbox runs nothing except Python is on the older, legacy tool type, which is named `code_execution_20250522`.